An overdue payables total of USD -10,976.21 is the example that Anthropic's Small Business plugin gives of vendor credits hidden inside a QuickBooks report. Credit memos, overpayments and returns get deducted within the aging buckets instead of appearing on their own, so a single large credit can turn a bucket negative and take the overdue figure with it. The plugin's QuickBooks report traps file lists this as Trap 6 and attributes the behavior to `qbo_accounting_get_ap_aging_summary`.